**Where to read official MCP server code**

To read the code of an official Model Context Protocol (MCP) server, open the `src/` directory of the GitHub repository `modelcontextprotocol/servers`. It holds a time and timezone server, a problem-solving server, a persistent memory server, servers for Git repositories, files and web content, and a test server. By name, these are Time, Sequential Thinking, Memory, Git, Filesystem, Fetch and Everything, which together are the current MCP reference servers.